**Briefing: amendment-history, matter workspaces and hand-offs**

*What it is.* Amendment-history is a skill in the Commercial Counsel plugin (`commercial-legal`) of Anthropic's claude-for-legal repository. Given a base agreement and every amendment to it, the skill reads them chronologically. It then produces either a whole-contract summary of changes over time or a trace of one provision, version by version, to the language that currently controls.

*Why it exists.* In the words of the skill file, by the third amendment "nobody remembers what the original said or which version of a clause controls."

*Where context comes from.* The skill has Claude check `## Matter workspaces` in the practice-level CLAUDE.md. If `Enabled` is `✗`, which is the default for in-house users, practice-level context applies and the matter machinery stays invisible.

*When matter workspaces are enabled.* With no active matter, Claude is to ask which one the work is for. The user can answer `practice-level` or run:

```
/commercial-legal:matter-workspace switch <slug>
```

The active matter's `matter.md` is loaded for matter-specific context and overrides, and outputs go to:

```
~/.claude/plugins/config/claude-for-legal/commercial-legal/matters/<matter-slug>/
```

Another matter's files must never be read unless `Cross-matter context` is `on`.

*What comes afterward.* Claude is told to close by offering to trace another provision, to run a full playbook review of the current agreement as amended, or to prepare a stakeholder summary of the key changes. The playbook review routes to vendor-agreement-review, and the summary routes to stakeholder-summary.